Annual planning is three weeks away, and Ingrid, chief marketing officer of a home appliance maker, wants to go from today's spending split to a proposed plan her team can approve. She asks her operations manager what Claude has available for that work.

The Lifesight connector for Claude, which links Claude to the Lifesight marketing measurement platform, includes eight budget-planning tools:

- `get_current_budget_allocation` and `compare_budget_scenarios`
- `start_budget_optimisation` and `get_budget_optimisation`
- `save_budget_plan` and `get_saved_plans`
- `request_plan_promotion` and `get_approval_status`

The optimisation tool names use the British spelling. Two conditions apply to Ingrid's project. Making a plan the workspace default requires separate human approval inside Lifesight. Comparing, forecasting, optimizing and saving plans do not transfer money, make payments or change spending on advertising platforms.